**Two engineers talk through a slow Claude Fable 5.2 feature**

Priya and Tomás maintain a document assistant that sends Messages API requests to Claude Fable 5.2 (`claude-fable-5-2`).

**Tomás:** Users say the short summaries take too long. Can we stop the model from thinking on those?

**Priya:** No. Claude Fable 5.2 uses adaptive thinking, where the model decides how much to think, and that stays on. What we can change is the effort parameter, which sets how deeply it thinks.

**Tomás:** Would that help the wait, or only the reasoning?

**Priya:** Effort is the control for three things: thinking depth, latency and cost. We never set it, so we run at the Claude API default for this model, which is `high`.

**Tomás:** Then let's change it everywhere.

**Priya:** The level is supposed to be chosen workload by workload. Short summaries and hours-long research sessions should each get their own decision.

**Tomás:** Suppose the research team likes its thinking depth but still wants text sooner.

**Priya:** They can look at fast mode. It gives faster output from Claude Fable 5.2 in Messages API requests, and it carries premium pricing, so they need to weigh the bill.

**Tomás:** One ticket is different. The user got no summary because of a classifier refusal.

**Priya:** Speed settings are the wrong place to look for that. A classifier refusal calls for fallback, which means our code handles the refusal and retries the request on another Claude model.